**Q: Isn't effort one global default in Claude Code? I picked a level with `/effort`, switched models, and found a different level waiting for me.**

The default is saved separately for each model. Claude Code 2.1.251 (August 28, 2026) changed `/effort` to save your default effort level per model, so each model kept its own setting when you switched. Set the level you want with `/effort` while each model is active.

For a temporary change, Claude Code 2.1.257 (September 1, 2026) added `s` in `/effort`, which changed effort for the current session only, matching `/model`.